A backend lead is pleased that a model passes nearly all her coding tasks, until a generated date-parsing function breaks on the first edge case she tries by hand. Each task had only three simple unit tests.

Anthropic's eval-audit-and-sweep skill covers this in its audit checklist, which warns that test-based and substring graders can be too lenient. A function can pass a few weak tests and still be wrong on every edge case. The checklist notes that when community efforts added more tests to popular code-generation benchmarks, several models' scores fell by double digits, because subtly broken solutions had been getting through. Its suggested test is direct: write an answer that is deliberately wrong but plausible, feed it to the grader, and confirm the grader fails it.